**I assumed the MongoDB Atlas notebook for Claude Managed Agents was only a vector search demo. Is that all it shows?**

No, vector search is one of four retrieval patterns in `CMA_with_mongodb_atlas.ipynb`. The Claude Managed Agents cookbook also covers full-text, hybrid and graph retrieval, with the graph pattern using MongoDB's `$graphLookup`. All four are presented as liftable building blocks, meaning pieces you can take into your own project. Beyond retrieval, the notebook builds an end-to-end fraud-review agent with a human in the loop. MongoDB Atlas serves as that agent's system of record and audit backbone, holding its decisions and an append-only audit trail in the same cluster.